A language-learning app's support agent was set up with the scope `tickets:read`, and the team now wants it to request different scopes. The developer looks for a way to edit the existing credential in place.

The credential is of type `wag`, used for workload authorization grants, the by-request beta in Claude Managed Agents that lets an agent reach an MCP server under its own identity. Updates are allowed for `display_name` and `metadata`, but everything inside `auth` is immutable, including `scope`. Changing such a field means replacing the credential:

1. Note the credential's current values.
2. Archive or delete it.
3. Create a new `wag` credential with the changed field.

The order matters. Once archived, a `wag` credential has no value for `scope`, `aud_tenant`, or `issuer`, so the developer can't read those settings back from it afterward.